**Getting Claude Code's default tool set in a Python agent**

An agent built with the Python Agent SDK can ask for Claude Code's default tools through a preset. The preset is a dictionary whose `"type"` is `"preset"` and whose `"preset"` is `"claude_code"`. It goes in the `tools` option of `ClaudeAgentOptions`, which accepts either a list of strings or a `ToolsPreset` and stays `None` when left unset.

```python
import asyncio
from claude_agent_sdk import query, ClaudeAgentOptions


async def main():
    options = ClaudeAgentOptions(tools={"type": "preset", "preset": "claude_code"})
    async for message in query(prompt="Create a Python web server", options=options):
        print(message)


asyncio.run(main())
```